# Zoom SDKs on iOS, Android, Linux and the Web: A Comparison

The Zoom plugin in Anthropic's knowledge-work-plugins repository is a partner-built Claude plugin, and its "Known Limitations & Quirks" reference records how Zoom integrations differ from one platform to the next. The points below are that reference's claims.

**Getting the SDK.** Native platforms and the web part ways at the download step. The Meeting SDK and the Video SDK have to be downloaded from the Zoom Marketplace (marketplace.zoom.us), and a developer must sign in first. Public package managers do not carry them for native platforms. The Web npm packages are the exception to the Marketplace requirement.

**iOS.** An iOS integration needs camera and microphone entitlements. Audio that continues in the background calls for special configuration as well.

**Android.** Camera and microphone access on Android comes through runtime permissions, where iOS uses entitlements. ProGuard rules may also be needed.

**Linux.** Running Zoom headless on Linux requires Xvfb, the X virtual framebuffer, for some features. Linux also allows less UI customization than the other platforms do.

**Web.** For the Video SDK on the web, the requirement takes the form of headers. Some features depend on SharedArrayBuffer and need these two:

```
Cross-Origin-Opener-Policy: same-origin
Cross-Origin-Embedder-Policy: require-corp
```

As of v1.11.2, this setup is elective for basic functionality.

The requirements vary in strength. The iOS entitlements and the Android runtime permissions are listed as plain requirements. Xvfb on Linux and the SharedArrayBuffer headers on the web apply to some features only, and ProGuard rules on Android are a possibility that depends on the project.